**How to pilot Claude Desktop with Claude for Government on one machine**

Newly installed, Claude Desktop connects to claude.ai. A value called the bootstrap address redirects it to Claude for Government, and your agency's settings arrive when the user signs in. This procedure sets that address by hand on one test device.

*Before you start,* confirm three things:

- The test account has a seat tier, the assignment that decides which models a member can use and how much.
- The device can reach Claude for Government.
- You have administrator rights.

*Set the bootstrap address*

1. Open Claude Desktop and do not sign in.
2. From the **Help** menu, turn on **Developer Mode**.
3. From the **Developer** menu, open **Configure Third-Party Inference**.
4. In the configuration window, select **Source** and enter the bootstrap address.
5. Leave every other setting as it is, and apply the changes.

*Sign in*

6. Once the app has restarted, choose **Sign in with your organization**.
7. The app displays a pairing code. Finish signing in from your browser.
8. Return to Claude. If it asks you to confirm the account, check the email address and select **Continue**.
9. A small window asks to apply settings and lists an address. Confirm that this address is on your Claude for Government host, and then select **Allow**.

The app is now connected to Claude for Government under the test account.